**Recording jurisdictions and regulators in Claude for Legal**

To tell the Claude for Legal plugins where an organization works and who regulates it, a user records every jurisdiction of operation and marks as primary the one where most of the work takes place. Regulators come next. The template suggests SEC, FTC, ICO, EDPB, ASIC and OAIC as examples and adds the instruction "only what applies". Any open regulatory matters are noted too, and "none" is an accepted answer. These entries make up the "Geographic and regulatory footprint" part of the Company Profile template in Anthropic's `claude-for-legal` repository.